A team lead is asked to approve an edit-review plugin for his team's Claude Code setup. His worry is that something sitting between Claude and the files could hold up or alter the changes.

The plugin is Replay Theater, a mod from the anthropics/claude-code-playground repository. While a turn runs, it records each file edit Claude makes through the Edit, Write and MultiEdit tool calls, keeping the file and the text before and after. According to its README, it only watches: it never blocks, changes or delays an edit.

Two details matter for his review. Edits are recorded when the tool is called, so an edit that someone then denies, or that fails, still shows in the replay. And Claude Code 2.1.280 has no MultiEdit tool; the mod handles MultiEdit, one step per edit, for builds that have it, but that path is untested.